**Claude Tag compared with the earlier Claude in Slack**

Claude Tag is the next generation of Claude in Slack, and it lives in the same place. The familiar ways of working still apply. In addition, Claude remembers context across days, schedules its own follow-ups, checks in proactively and acts under its own identity. Claude in Slack switched over to the Claude Tag experience on August 3, 2026. Claude Tag is available in beta on Team and Enterprise plans.